Workspace requests in the Admin API turn into sensitive actions under specific conditions. `POST /v1/organizations/workspaces` and `POST /v1/organizations/workspaces/{workspace_id}` qualify when they include `external_key_id`, which sets the workspace's external key, or `inference_data_privacy`, which sets its External Storage or human review. `POST /v1/organizations/workspaces/{workspace_id}/archive` qualifies when the workspace has External Storage attached. A sensitive action in a Claude Console organization needs an `org:admin` access token by default. A Console Admin API key can't set External Storage or human review even with the exception for API keys on.